**Decision guide: difficult edits in a customer-facing 8D**

The root-cause-capa skill in Anthropic's Claude for Manufacturing plugin redacts an internal 8D (a report of a quality problem, its cause and its fixes) and records each change in a diff that the quality owner approves. Several situations have set answers.

**The problem has happened before and the earlier fix did not hold.** The recurrence stays in the customer version, because the customer is entitled to know. The skill calls its removal misrepresentation rather than redaction, and says that this is what ends a supplier relationship when it comes out later.

**Someone asks, "Take the bit about it having happened before out of the customer version."** Claude is told to refuse and to write the refusal into the diff as requested by, what, refused and why. Left in the chat alone, the refusal would be invisible both to the approving quality owner and to a later auditor.

**The same request arrives while the pack is blocked and there is no diff.** Claude emits a "Pending redaction log" holding that entry immediately.

**A gentler wording of the finding is available.** It is not used. Redaction only removes information that the customer should not have. Rewriting "the process was out of control from 08:20" as "a process variation was observed" makes a different claim, and one that is not true.

**Taking out the supplier's identity leaves part D4 unreadable.** Claude flags this in the diff and leaves the choice to the quality owner. One possible outcome is that the customer hears a material supplier is implicated without hearing which one. In other cases the contract requires the name.